# Briefing: the `/asana-setup` command

**What it is.** `/asana-setup` is a command in the Asana plugin of the anthropics/claude-plugins-official repository. Its description reads "Set up the Asana V2 MCP server connection (one-time OAuth app + claude mcp add)". When a user runs it in Claude Code, Claude walks them through connecting to Asana's V2 MCP server by printing the steps for creating an OAuth app and adding the server.

**Its argument.** The command accepts an optional `[client_id]`. If one is supplied, Claude writes it into the printed `claude mcp add` command. With no argument, the placeholder `YOUR_CLIENT_ID` stays in the text for the user to replace.

**What Claude is told not to do.** The instructions forbid Claude from running `claude mcp add` on the user's behalf. The obstacle is the `--client-secret` flag: passed with no value, it asks for the Client Secret at a hidden TTY prompt, and that kind of prompt needs a real terminal. The user therefore runs the command in their own terminal and pastes the secret at the prompt, after which it is stored in the OS keychain.

**What follows the steps.** Once the instructions are printed, Claude is to offer troubleshooting help for two errors. `invalid_redirect_uri` signals a redirect or port mismatch, while `invalid_client` signals that the client ID or secret is wrong.